A logistics company has a Java billing system, a Ruby customer portal and a Go dispatch service. All three call the Claude API through hand-written HTTP code, because the team avoided client libraries still in beta.

Anthropic's official SDKs for these languages each had a first stable release in 2025. The Java SDK (`anthropics/anthropic-sdk-java` on GitHub) moved from beta to stable on March 31, 2025. The Ruby SDK (`anthropics/anthropic-sdk-ruby`) launched in beta on April 9, 2025 and became stable on May 21, 2025. The Go SDK (`anthropics/anthropic-sdk-go`) went from alpha to beta on March 31, 2025 and reached stable on May 22, 2025.

Each service can therefore swap its custom client for a stable official SDK.